A new hire at a 3D-printing shop must produce an encryption key for the shop's quote-drafting assistant on Claude Platform on AWS, and asks his mentor for a screen-by-screen checklist. The key is a customer-managed encryption key (CMEK), made in the AWS KMS console under **Customer managed keys**, **Create key**, in the workspace's region.

1. **Configure key:** symmetric, encrypt and decrypt, KMS origin, single-Region.
2. **Add labels:** enter an **Alias** such as `anthropic-cmek`.
3. **Define key administrative permissions:** select nobody.
4. **Define key usage permissions:** select nobody, and add nothing under **Other AWS accounts**.
5. **Edit key policy:** click **Edit** and replace the whole policy with the prepared one.
6. **Review:** click **Finish**.

One task remains after the wizard closes. He opens the new key under **Customer managed keys** and copies its ARN for the person adding it in the Claude Console.